**Designing write tools for an MCP tunnel in Claude Enterprise**

*I've built a slow tool that creates records. Do tunnel reconnects happen in some nightly window that I can avoid, and does the tunnel retry for me?*

There is no window to plan around. The tunnel client's connections close routinely, at any time of day, and any call in progress can fail when they do. After such a failure, the member or Claude has to send the call again. The longer a call runs, the greater its risk, which puts your slow tool among the most exposed. Make long-running tools safe to call more than once. For a tool that creates records, that means a repeated call with the same request shouldn't produce a duplicate record.